The `k12-lesson-differentiation` skill's science reference, in anthropics/k12-teacher-skills, tells Claude to detect whether a teacher uses OpenSciEd (OSE). Use is confirmed in either of two ways. The teacher may say so explicitly ("OpenSciEd," "OSE," "we use OpenSciEd"), or the uploaded lesson may contain OSE structural markers: Driving Question Board (DQB) references, Scientists Circle or consensus model activities, or "What are we figuring out?" framing in the objective. The teacher's explicit statement wins over signals from the provided lesson, including any curriculum branding on it.